**`tunnel-gateway` and `tunnel-client` signatures**

`tunnel-gateway` (the proxy) and `tunnel-client` are the two images in a Claude Enterprise MCP tunnel release. Both are signed by Anthropic's release workflow, as is the Helm chart. None of Helm, Argo CD or Docker inspects those signatures, which leaves the check to the engineer. It has to be done ahead of every install and every upgrade, not only the first deployment.